**Our receiver has TLS, listens on port 8443, and sits at a hostname that only our internal DNS knows. Good enough for Managed Agents webhooks?**

It meets one of the three requirements. A Managed Agents webhook endpoint URL must:

- use HTTPS,
- be on port 443,
- have a publicly resolvable hostname.

TLS covers the first. Port 8443 fails the second, and a name that resolves only on internal DNS fails the third. Anthropic is the party sending the POST when a Managed Agents resource changes state, so the address has to work from outside your network. Expose the handler at a public hostname on port 443, then register that URL in the Console under Manage -> Webhooks.